Client coverage is narrower for SDK tracing than for API tracing in Claude's OpenTelemetry feature. SDK tracing reaches only clients that use the Anthropic SDK. API tracing, produced by the Claude API, reaches any client, and the OpenAI SDK is included in that. Running the two together also covers any client. For traffic that does not go through the Anthropic SDK, API tracing has to be part of the setup.